OSS Scanner is an opt-in vulnerability scanner for the open-source ecosystem. Anthropic announced its launch in an article dated October 8, 2026, and said the service was informed by its experience using Claude to find vulnerabilities during Project Glasswing. According to the announcement, projects that join OSS Scanner will receive thorough, periodic security scans by Anthropic's strongest models at no cost.